**Sizing a structured request without compiling its schema**

A developer may want to know how many tokens a schema-constrained Claude request contains before sending it for a response. That number can be obtained with no schema compilation, the step that the API performs ahead of generating JSON outputs. The feature that provides it is token counting, which supports structured outputs requests.